Walking through every version of a Claude Enterprise plugin in Python requires no pagination code. The object that the Anthropic Python SDK returns requests further pages from the Plugins API on its own while a loop consumes it. The method that produces this object is `client.organization.plugins.versions.list`, used here with an Enterprise Admin API key that has `read:plugins`:

```python
client = anthropic.Anthropic()

versions = client.organization.plugins.versions.list(
    "plugin_01Hq3vX8kZcN2mB7pR4tY9wL", limit=50
)

for version in versions:
    print(version.id)
```